# Four steps to verbatim mid-task messages from Claude Fable 5

Suppose a user asks a question while a long, asynchronous Claude Fable 5 agent is still working, or the agent finishes a code snippet the user needs now. A client-side send-to-user tool lets the agent deliver such text exactly as written while its turn continues. Drafted messages and progress updates with specific numbers fit the same channel.

**Step 1: define the tool.**

```json
{
  "name": "send_to_user",
  "description": "Display a message directly to the user. Use this for progress updates, partial results, or content the user must see exactly as written before the task finishes.",
  "input_schema": {
    "type": "object",
    "properties": {
      "message": {
        "type": "string",
        "description": "The content to display to the user."
      }
    },
    "required": ["message"]
  }
}
```

**Step 2: display the input.** The tool's input is itself the message. When a call arrives, render it directly in your interface. Tool inputs are never summarized, so what the model wrote is what the user sees.

**Step 3: acknowledge.** Return a simple acknowledgement as the tool result. The agent then carries on.

**Step 4: tell the model to use it.** A definition alone is not enough, because Claude Fable 5 rarely calls this tool unless the system prompt instructs it to. Add:

```text
Between tool calls, when you have content the user must read verbatim (a partial deliverable, a direct answer to their question), call the send_to_user tool with that content. Use send_to_user only for user-facing content, not for narration or reasoning.
```

**Warning.** Keep narration and internal reasoning out of `send_to_user`. Calling it too often for content not meant for the user defeats its purpose.